Claude Managed Agents, Anthropic's APIs for building and deploying cloud-hosted agents, got Pendo to production in about three days, according to Pendo's Chief AI Officer Zain Lakhani. He contrasted that with months of Pendo trying to build the same thing itself. Lakhani said Managed Agents provides what Pendo had been asking for: session management, shared memory and sandboxing. All three were gaps that Pendo previously had to fill on its own.